An astronomy club volunteer projects a terminal onto the wall during open nights and types visitors' questions into a small Python program. The audience waits in silence until Claude's full answer is printed at once.

The Anthropic Python SDK has a streaming helper for the Claude Messages API. `client.messages.stream(...)` is opened in a `with` block, and `stream.text_stream` yields the text pieces as they arrive:

```python
import anthropic

client = anthropic.Anthropic()

with client.messages.stream(
    model="claude-opus-5-6",
    max_tokens=1024,
    messages=[{"role": "user", "content": "Why does Saturn have rings?"}],
) as stream:
    for text in stream.text_stream:
        print(text, end="", flush=True)
```

`end=""` keeps Python from adding a newline after each piece, and `flush=True` pushes each piece to the projected screen right away. The model here is Claude Opus 5.6, and the volunteer never has to parse the underlying server-sent events.